# Troubleshooting: version problems in an MCP client

This entry applies to clients built for the Model Context Protocol (MCP) specification, version 2026-07-28.

## Symptom 1: on stdio, the client cannot tell modern servers from legacy ones

**Background.** Modern servers take protocol details in a per-request `_meta` object. Legacy servers use the `initialize` handshake.

**Cause.** Fallback logic that waits for an HTTP status code has nothing to read, because stdio provides no such code for each request.

**Fix.** A stdio client that supports both kinds of server SHOULD make `server/discover` its first message and treat it as a probe, then follow the specification's stdio backward-compatibility rules for the fallback. The request takes the standard `_meta` and no further body parameters:

```json
{
  "jsonrpc": "2.0",
  "id": "discover-1",
  "method": "server/discover",
  "params": {
    "_meta": {
      "io.modelcontextprotocol/protocolVersion": "2026-07-28",
      "io.modelcontextprotocol/clientInfo": {
        "name": "ExampleClient",
        "version": "1.0.0"
      },
      "io.modelcontextprotocol/clientCapabilities": {}
    }
  }
}
```

## Symptom 2: a request fails with `UnsupportedProtocolVersionError`

**Cause.** The server does not support the protocol version that the request named.

**Is skipping discovery the bug?** Skipping it is permitted. A client may invoke any RPC inline without calling `server/discover`, provided that it handles this error when the versions do not match.

**Fix.** Either add handling for `UnsupportedProtocolVersionError`, or learn the server's versions in advance. The `DiscoverResult` returned by `server/discover` contains `supportedVersions`, for example `["2026-07-28"]`. That array names the protocol versions the server accepts, and the client should use one of them in the requests that follow.